An expired server certificate, a Subject Alternative Name that doesn't match `*.<tunnel-domain>`, and a signing CA that isn't registered with Anthropic for the tunnel in question are the three problems to rule out when Anthropic rejects a tunnel proxy's certificate. They concern inner TLS, the connection from Anthropic to your proxy in an MCP tunnel on Claude Platform (research preview). The proxy reports such a rejection by logging `tls handshake failed`.